**Q: I have `ANTHROPIC_API_KEY` set in my environment and I'm also using the Vertex client. I assume that key isn't supposed to reach the platform's servers?**

Correct. One of the rules the Claude SDKs share is that a platform client never sends a first-party credential to the platform's host. The CLAUDE.md contributor file of anthropics/anthropic-sdk-typescript states the rule and lists what counts as first-party: `ANTHROPIC_API_KEY`, `ANTHROPIC_AUTH_TOKEN`, and a profile. It holds for any platform client, which in the TypeScript repository means the separately released packages in `packages/{aws,bedrock,foundry,google-cloud,vertex}-sdk`. A contributor who changes how one of those clients resolves credentials has to keep all three kinds away from the platform's host.